**The `matcher` field on `ElicitationResult` hooks**

On a Claude Code `ElicitationResult` hook, the `matcher` field is compared with the MCP server name. The event runs after a user responds to an elicitation, meaning an MCP server's request for user input, so the matcher decides which server's responses reach the handler. This settings entry targets a server named `issue-tracker`:

```json
{
  "hooks": {
    "ElicitationResult": [
      {
        "matcher": "issue-tracker",
        "hooks": [
          {
            "type": "command",
            "command": "${CLAUDE_PROJECT_DIR}/.claude/hooks/check-response.sh",
            "args": []
          }
        ]
      }
    ]
  }
}
```